**Secondary objectives and secondary endpoints (NIH/FDA clinical protocol template)**

Secondary objectives are defined in the NIH/FDA clinical protocol template of Anthropic's anthropics/healthcare clinical-trial-protocol skill as goals that will provide further information on the use of the intervention. The matching secondary endpoints should be clearly specified and may relate to efficacy, safety or both. According to the template, they may provide supportive information about the study intervention's effect on the primary endpoint, or they may demonstrate additional effects on the disease or condition.